Olga, a database administrator, has a huge SQL dump in which an old schema name must be replaced. She asks Claude Code to handle it and receives `File is too large to edit`. On another dump, an attempt to replace the whole file returns `The existing file is too large to overwrite (1GB limit)`. She starts planning to cut the dumps into pieces, edit each one and stitch them back together.

That manual splitting is not the recommended fix. For either message, Claude Code's remedy is to ask Claude to change the file with a shell command.

Olga's new prompt is short: "Rename the schema in this dump with a shell command." Both messages concern file size, and the overwrite message names its ceiling as 1GB, so repeating the original edit request on the same file does not address the cause.